**Q: Our engineers only want the Claude Code interface in the desktop app. Is there a Code-only setup for Claude Desktop on 3P?**

There is. In your Claude Desktop on third-party (3P) configuration, set `desktopHome` to `off` and leave Code turned on. Users then get only Code, the embedded Claude Code interface that runs the same engine as the standalone CLI with a graphical session manager.

Code is on by default, so keeping it on means that you don't set `isClaudeCodeForDesktopEnabled` to `false` for those devices. That key controls the opposite arrangement: `false` stops users from opening Code and leaves the Claude tab as it is. Set `desktopHome` in the place that your devices get their configuration from.